**Quick check: Unwrap's Claude plugin has tools for segments and filters, correct? I need the exact names.**

Correct. The Unwrap plugin's listing in the Claude marketplace includes three tools in that area: `search_segments`, `list_segment_field_values` and `discover_filter_schema`. The first two have "segment" in their names and the third has "filter." They appear one after another, in that order, among the plugin's 24 tools. Unwrap is a plugin for searching and analyzing customer feedback, and its description says that users can filter by metadata. The listing names these three tools but doesn't document their arguments.